# Known Documentation Problems in Zoom's Electron Meeting SDK

The Zoom plugin for Claude is kept at `partner-built/zoom-plugin` in the `anthropics/knowledge-work-plugins` GitHub repository. It helps with planning, building and debugging Zoom integrations. Its Meeting SDK skill has material for Electron, and among the troubleshooting files there is a page titled "Deprecated and Contradictions". The page collects observations from two places: crawled Zoom documentation and the SDK package context that was provided. Four issues are recorded, each paired with a recommended action:

1. Contradictory guidance about Electron versions.
2. Modules flagged as deprecated in the API reference.
3. Caveats about feature availability.
4. A caveat about Python and the build toolchain in the sample notes.

The first issue accounts for the word "contradictions" in the title. According to the plugin's notes, the README shipped with the SDK package mentions installing Electron `33.0.0`. That same README also states that the sample app currently does not support Electron 10 or above. Version 33 is above version 10, so the two statements conflict.

The second issue accounts for the word "deprecated". The plugin's notes report that the crawled API reference marks deprecations in several areas, and they name webinar modules and some setting-related modules as examples. Two rules follow. New code should not take on dependencies on deprecated modules. Where legacy support is required, the deprecated module should be isolated behind an adapter interface, meaning a layer of the application's own code that the rest of the app calls in place of the module itself.